**Our nodes can't run gVisor or Kata. Does that rule out self-hosted Claude Managed Agents?**

It doesn't, but there is a cost. On Amazon EKS, AKS, or a generic Kubernetes cluster whose nodes can't run gVisor or Kata, sandboxes can run under `runc`. They then share their node's kernel, which isolates them less than a sandboxed runtime does.

For comparison, the standard setup on a cluster that isn't GKE, EKS, or AKS is `platform: generic` in `cma-values.yaml`. It needs a RuntimeClass for gVisor or another sandboxed runtime, and you put that RuntimeClass's name in `runtimeClass.name`:

```yaml
platform: generic
runtimeClass:
  name: <your-runtimeclass-name>
```